An agent in a `limited` cloud sandbox can keep using its memory even though Claude API calls that write to memory stores fail there with 403. The restriction in Claude Managed Agents (beta) targets API requests alone. File operations on mounted stores are governed by each store's access mode, so the agent reads and writes as that mode allows. The mounted memory stores are found under `/mnt/memory/`.